**Q: To keep things simple, I made one global fallback state and gave it to every Claude client in the app. Any problem with that?**

Yes. In client-side fallback (the beta SDK middleware that retries refused requests on models you list), the state object records which model answered, and it belongs to a single client. Reusing it is correct across the requests of one conversation. Sharing it across clients is not.

Suppose one client's middleware lists three fallback models and another's lists just one. A state that has been used with the longer list and is then used with the shorter one can make the SDK report that the state's index is out of bounds. That error means the state was shared with a middleware holding a longer list. Give every client a separate state.